An enforced Claude Desktop restart can come later than its deadline. Since v20.12914.0 (2026-12-31), uploads, imports, and commands in a Terminal tab held it back for as long as 6 hours, and a locked keychain on a Mac could add up to another 6, with sleep not counted. An administrator who wants none of these delays uses `0` as the value of `relaunchEnforcementHours`.